In a greenhouse-automation company's cluster, a cloud-SDK sidecar hands each workload its identity token as a file. The platform engineer wants the installer that connects the climate-control server to Claude to use that token as well.

The Anthropic Helm chart for MCP tunnels on Claude Platform (research preview) allows it. With programmatic access, its setup component authenticates through Workload Identity Federation, by default presenting a projected Kubernetes ServiceAccount token. An OIDC token from another identity provider, such as a cloud-SDK sidecar, SPIFFE or Vault, can take its place.

In `values.yaml`:

1. Declare the volume holding the token in `setup.extraVolumes`.
2. Mount it with `setup.extraVolumeMounts`.
3. Set `api.wif.tokenFile` to the mount path.

The chart copies that path into `ANTHROPIC_IDENTITY_TOKEN_FILE`, which is where the setup component looks for the token.